**`PROXY_IMAGE` and `TUNNEL_CLIENT_IMAGE` values in `.env`**

`PROXY_IMAGE` points to the `tunnel-gateway` image and `TUNNEL_CLIENT_IMAGE` to the `tunnel-client` image, each by digest. They appear in `.env` on a Docker Compose host added to a Claude Enterprise MCP tunnel, next to `TUNNEL_ID` and `TUNNEL_DOMAIN`. Take all four values from the `.env` file of the first host, the one set up first.

```bash
cat > .env <<'EOF'
TUNNEL_ID=tnl_01...
TUNNEL_DOMAIN=abc123.tunnel.anthropic.com
PROXY_IMAGE=us-docker.pkg.dev/anthropic-public-registry/images/tunnel-gateway@<gateway-digest>
TUNNEL_CLIENT_IMAGE=us-docker.pkg.dev/anthropic-public-registry/images/tunnel-client@<client-digest>
EOF
```